A developer running a travel-booking assistant on the Claude API wants a second model to answer whenever the first one declines a request. She assumes that any model will do and starts writing the retry code.

Whether the choice is free depends on how she retries. Each Claude model has a set of permitted fallback models, the models allowed to take over its refused requests. Two things must name one of them: an entry in the request's `fallbacks` list, and a retry that redeems fallback credit by sending a credit token. The set that counts belongs to the model she originally requested.

Her third option has no such limit. A retry that she sends herself without a credit token can go to any model. If her preferred backup isn't permitted for her requested model, that tokenless retry is the way to reach it.